For a product demo, the builder of a home-brewing assistant wants to show how much a months-long chat shrank after its older turns were summarized. Claude's token counting endpoint returns both figures for a conversation that uses threshold compaction, the beta Messages API feature that condenses older context into `compaction` blocks. In Python, call the beta method with the compaction header and edit, here for Claude Opus 5.6:

```python
count_response = client.beta.messages.count_tokens(
    betas=["compact-2026-01-12"],
    model="claude-opus-5-6",
    messages=messages,
    context_management={"edits": [{"type": "compact_20260112"}]},
)

print(f"Now: {count_response.input_tokens}")
print(f"Originally: {count_response.context_management.original_input_tokens}")
```

`input_tokens` is the current count, with the `compaction` blocks in `messages` applied. The original count sits one level down, under `context_management`, as `original_input_tokens`. Running this call does not start a new compaction.